At a faculty senate meeting, a philosophy professor asks what the company behind Claude has actually said about its responsibilities to universities, and who it thinks should be steering.

Anthropic states that it believes AI has the power to fundamentally transform education for the better, with a condition: only if educators and higher education institutions lead the charge.

It lists three commitments to responsible AI in higher education. The first is to ensure equitable access, by partnering with institutions to make AI-enhanced education accessible to all students, regardless of background. The second is to protect privacy and ensure security. The third is to provide transparency, which Anthropic describes as honestly sharing what Claude can and can't do, so that institutions can make informed decisions about how AI fits their educational environment.